**Moving the restart window value at Claude Desktop 1.46388.1**

A fleet updating from a Claude Desktop release older than 1.46388.1 needs its restart window relocated if the organization's bootstrap server, which returns per-user configuration, uses nested JSON. The older releases ignore `lifecycle` and look here:

```json
{ "bootstrap": { "relaunchEnforcementHours": 24 } }
```

The new location is `lifecycle.relaunchEnforcementHours`, beside `lifecycle.configRecheckIntervalMinutes`, which controls how often running apps check for a new response. Servers that send the flat format keep the same key name. The nested format in which this move applies is called `bootstrap-config-v2`.